After an upgrade from Claude Haiku 4.5, usage logs may show noticeably more input tokens for a routing prompt that nobody touched. Growth of around 30 percent is expected, though it can be more or less depending on the text. The cause is the newer tokenizer in Claude Haiku 5.5, which breaks identical input into more tokens. Multi-turn conversations grow further for a separate reason: Claude Haiku 5.5 keeps thinking blocks from all earlier assistant turns in context and counts them as input tokens, while Claude Haiku 4.5 kept only the latest turn's blocks.